A spreadsheet of monthly vendors keeps a food-truck ordering app's costs in view. After choosing the Google Cloud route to Claude that Anthropic operates, the founder starts adding a row for a separate Anthropic invoice covering that usage.

The charges belong with Google Cloud. Claude Models on Google Cloud (Anthropic managed) is billed through Google Cloud Marketplace, and what the app spends appears on the Google Cloud bill. This is so even though Anthropic operates the Claude API and the project has an Anthropic organization.

Picking Claude Models on Google Cloud (Google managed) would have led to the same bill by another path:

| Offering | How it is billed | Where charges appear |
| --- | --- | --- |
| Anthropic managed | Google Cloud Marketplace | Google Cloud bill |
| Google managed | Google Cloud, as Agent Platform usage | Google Cloud bill |

The founder tracks the cost under Google Cloud either way.